A field technician shows his administrator his phone: a connector tool she blocked for his role last week still looks switched on in the Claude app's connector settings. She wonders whether the block reached mobile at all.

It did. On Claude Enterprise plans, connector permissions from custom roles are enforced in Claude Mobile on both iOS and Android for members whose role is "Custom." Blocked tools are stripped from what Claude can see, and any call to them is rejected. Enforcement happens on Anthropic's servers rather than in the app.

What the technician noticed is a display gap. A blocked tool may still look active in mobile connector settings until interface updates ship, but it can't be used. The administrator doesn't need to change the role; the block on the Connectors tab of the role editor already applies to his phone.